**`HTTPS_PROXY`, `HTTP_PROXY` and `NO_PROXY` in Claude Code managed settings**

`HTTPS_PROXY`, `HTTP_PROXY`, and `NO_PROXY` changed behavior for third-party (3P) deployments in Claude Desktop v1.44121.1 (2026-09-02). When set in the `env` block of Claude Code's managed settings, they applied to Chat, Cowork, and Code sessions even when the computer had a system proxy configured. The managed settings in question were `managed-settings.json` or the organization's server-managed Claude Code settings.